Late on a Thursday, a solo developer finishes upgrading the video meeting library in the app he built for a book club network. The app compiles, and he wants a quick run-through of the basic operations before he ships it.

The Zoom plugin for Claude puts this in step 4 of its upgrade checklist for the Zoom Meeting SDK React Native wrapper: re-run the smoke tests, meaning short checks of core functions. The sequence is:

```
init -> isInitialized -> join/start -> cleanup
```

He runs init, checks isInitialized, goes through join/start, and finishes with cleanup. The checklist calls for repeating these tests because the wrapper and the native SDKs evolve. The plugin's version drift guidance also says to re-test both the join and host-start flows after an SDK bump, so he exercises each of them.